**What is beta in C# tool use**

Cake orders at a bakery chain pass through a C# assistant that lets Claude check pickup slots and prices. Its developer would like the back-and-forth of running those lookups handled automatically, and he wants to note in the project readme which parts depend on beta features.

In the Anthropic C# SDK, tool use is supported via the Messages API. The piece that automates the cycle is `BetaToolRunner`, which runs automatic tool execution loops. It is beta, and it is found with the other beta helper utilities:

```csharp
using Anthropic.Helpers.Beta; // BetaToolRunner
```

That helper namespace is separate from `Anthropic.Models.Beta.Messages`, which holds beta-endpoint types such as `BetaMessage`. The SDK's Managed Agents support is beta as well. For the readme, `BetaToolRunner` goes on the beta list, and Managed Agents joins it if the bakery adopts it.